Operating an agentic system for tens of millions of monthly users brings tradeoffs in cost and reliability. Those tradeoffs, along with what the Canva AI team would change if it built the platform from scratch today, are topics in an architecture walkthrough given by Danny Wu, Head of AI Products. Canva AI is described as a fully agentic, conversational platform leveraging Claude. Wu's talk is part of Code w/ Claude 2026 and carries the title "Inside Canva AI: Architecting an agentic system for tens of millions of users."